**We've built our own web app with its own design, and I want Zoom meetings to appear inside it, with some say over where things go. I'd also like to work with Promises. Am I right that Component View is the option for that?**

Yes, by the criteria in the Component View (React) example of the Zoom plugin, a Claude plugin in the partner-built section of Anthropic's knowledge-work-plugins GitHub repository. That example says to use Component View in the Zoom Meeting SDK for Web when you want an embeddable meeting experience inside your own UI, and when you want Promise-based APIs and more layout control. Your three wishes map onto those conditions directly: the meeting sits within your interface, you get more control over its layout, and the APIs are built on Promises.